Which lines should go first when there is only an afternoon to make a system prompt cheaper? The developer of a gym chain's membership assistant, running on Claude Opus 5, finds two near the top: one says "verify twice" and the other says "be maximally thorough".

Both are good candidates. In Anthropic's support-desk prompt-audit evaluation (44 tickets, deterministic grading, August 2026), each pattern was added separately to a clean system prompt, so its cost could be isolated. On Claude Opus 5, removing "verify twice" cut the cost per ticket by a third. Removing "be maximally thorough" cut it almost as much.

The developer can delete one line at a time, replay a saved set of freeze, cancel and billing questions on Claude Opus 5, and check cost per ticket and accuracy after each deletion. The figures come from that one ticket set, so the gym's savings may differ.